A firmware team for smart thermostats wants an agent that can reach their GitHub projects. One engineer is searching the agent definition for a place to paste an access token.

With Claude Managed Agents in the Ruby SDK (beta namespace), the connection goes through GitHub's MCP (Model Context Protocol) server, and the agent's declaration of that server carries no auth. Three pieces are needed. The agent declares the server in `mcp_servers`, and it lists an `mcp_toolset` entry in `tools` whose `mcp_server_name` is the server's name. The session then attaches a vault, which is where the credentials go, through `vault_ids`.

```ruby
agent = client.beta.agents.create(
  name: "GitHub Assistant",
  model: :"claude-opus-5-6",
  mcp_servers: [{type: "url", name: "github", url: "https://api.githubcopilot.com/mcp/"}],
  tools: [{type: "mcp_toolset", mcp_server_name: "github"}]
)

session = client.beta.sessions.create(
  agent: agent.id,
  environment_id: environment.id,
  async_tools: {type: "enabled"},
  vault_ids: [vault.id]
)
```

The agent is created once during setup; each session reuses its stored ID.